The Team Chat OAuth setup example in the partner-built Zoom plugin for Claude condenses OAuth for the Zoom Team Chat API into a five-step flow summary:

1. Redirect the user to the Zoom authorize URL.
2. Receive a `code` at the redirect URL.
3. Exchange the `code` for an `access_token` and a `refresh_token`.
4. Store the tokens per user.
5. Refresh the access token when it expires.

The example is published in the anthropics/knowledge-work-plugins repository on GitHub.